**A conversation about what an eval loop will cost**

Two engineers are planning an eval hill-climb for a Claude-powered support app served through Bedrock. A hill-climb runs a fixed eval, changes something in the app, reruns the eval and repeats.

**Mara:** Finance wants one number for the whole loop.

**Dev:** Give them `(N + 1) × R × $X`. N is the rounds we plan, and the extra one pays for the baseline. R is reps, meaning how many times each case is repeated. $X is what one pass over the eval set costs at a single rep.

**Mara:** I could ballpark $X from the average ticket length.

**Dev:** We don't guess it. We have last week's results file, so we total the `usage` fields across every case in it. Without that file, we'd do a small sample run first.

**Mara:** Our grader is a model too.

**Dev:** Then the judge calls go into the same sum.

**Mara:** And I multiply by the first-party per-token prices?

**Dev:** Not for us. The prices have to come from the provider serving the requests, so we look up Bedrock's. A team on Vertex would look up Vertex's. Cached reads are cheaper than base input tokens, so price those at their own rate.

**Mara:** Is anything missing from the total?

**Dev:** Each round has analysis turns, where the transcripts get read and a change is proposed. We add a rough allowance for them. It is typically small relative to the eval itself.

**Mara:** They also asked how long a pass takes.

**Dev:** That gets measured. We time a real run from start to finish and scale from it.